# Code review: a per-role cost report for a Claude Managed Agents session

The Python function under review summarizes a multiagent session through the beta Managed Agents API, with `BETAS` as the beta list.

```python
def report(session_id):
    threads = list(client.beta.sessions.threads.list(session_id, betas=BETAS))
    primary, workers = threads[0], threads[1:]
    for t in threads:
        u = t.usage
        tokens = u.input_tokens + u.cache_creation.ephemeral_5m_input_tokens
        print(tokens, "$" + u.list_cost.amount)
```

**Roles are guessed from position.** Identify the orchestrator by `parent_thread_id is None`; threads that have a parent are workers. A solo-agent session has no child threads, so guard the worker lines with `if workers:`.

**The input count is incomplete and can crash.** Total input has four parts: `input_tokens`, `cache_read_input_tokens`, and the 5-minute and 1-hour cache-write counts under `cache_creation`. A thread with no cache activity has `cache_creation` set to `None`.

**The cost is printed 100 times too large.** `list_cost.amount` is an integer string in cents.

**The report omits the model and output.** Each thread exposes `agent.model.id`, `usage.output_tokens` and `usage.list_cost`.

```python
def total_input(u):
    cache = u.cache_creation
    return (
        u.input_tokens
        + u.cache_read_input_tokens
        + (cache.ephemeral_5m_input_tokens if cache else 0)
        + (cache.ephemeral_1h_input_tokens if cache else 0)
    )

def dollars(list_cost):
    return float(list_cost.amount) / 100

def report(session_id):
    threads = list(client.beta.sessions.threads.list(session_id, betas=BETAS))
    primary = next(t for t in threads if t.parent_thread_id is None)
    workers = [t for t in threads if t.parent_thread_id is not None]
    print(primary.agent.model.id, total_input(primary.usage),
          primary.usage.output_tokens, dollars(primary.usage.list_cost))
    if workers:
        workers_in = sum(total_input(t.usage) for t in workers)
        print(workers_in, sum(dollars(t.usage.list_cost) for t in workers))
        print(f"{workers_in / (workers_in + total_input(primary.usage)):.0%}")
```

The last line prints the workers' share of all input tokens.